**Q: My understanding is that the meeting passcode isn't always needed when a Mac app uses the Zoom Meeting SDK. Can someone confirm before I make it a hard requirement in my setup script?**

Your understanding matches what the Zoom plugin for Claude documents. Its macOS Meeting SDK reference, in Anthropic's knowledge-work-plugins repository, lists `ZOOM_MEETING_PASSWORD` as the meeting passcode and marks it "Conditional" rather than "Yes" in the Required column. By contrast, `ZOOM_SDK_KEY`, `ZOOM_SDK_SECRET` and `ZOOM_ROLE` are marked as required outright.

When you do need the passcode, take it from the Zoom invite details or from the Meetings API.